Before committing a vault, a skill or a deployment to version control, a Claude Platform developer should know that the file layout depends on the kind of resource. The same holds for the three remaining kinds that can be kept this way: memory stores, agents and environments. All six are handled, each with its own layout, by one command of the Anthropic CLI (`ant`):

```
ant apply
```